**Q: Trying out the advisor tool. I figured server tools never need a beta header, so is the `type` string enough?**

Not for this one. The advisor tool on the Claude API is a server tool, so it runs on Anthropic's infrastructure, but it does require a beta header. You need both pieces:

- In the `tools` array, the type `advisor_20260301`.
- As the beta header, `advisor-tool-2026-03-01`.

Your assumption holds for web search, web fetch, code execution and tool search, which need no beta header. Among the server tools, advisor and the MCP connector (`mcp_toolset`) are the two that do. Supported models vary by tool, so check that the model you target works with advisor.